**Shareable link option for Claude gift subscriptions**

The shareable link was a delivery option for Claude gift subscriptions bought while purchasing was still available. Choosing it meant that the purchaser received a link and decided how to pass it on. The link could go in a card, be sent in a text message, or be given in person. New Claude gifts cannot currently be purchased.